**Troubleshooting: a resumed session on Docker Compose has lost its files**

*Applies to self-hosted Claude Managed Agents on Docker Compose.*

**Symptom.** A session continues after a pause. Its Git repositories are present as fresh clones, but everything else that the agent wrote to `/workspace` is missing.

**Meaning.** The session's volume, the storage behind `/workspace`, is gone. A session that carries on without its volume receives new clones of its repositories and none of its other files.

**Check 1: did the stack remove it on schedule?** An idle session with no tool call waiting loses its volume 7 days after its last turn. The same 7 days apply to a session that ended by a failure, archived or not. Otherwise, archiving removes the volume within about 1 hour, and deletion removes it within about 2 hours. A session that was waiting for your client or a worker to answer a tool call is a different case: it holds its volume for the whole wait.

**Check 2: did someone prune volumes?** Running `docker volume prune --all` on the Docker host deletes the files of live sessions that are between turns. Never run it there.

**Prevention.** If sessions sit idle for longer than a week, extend the retention in `.env`:

```
CMA_SANDBOX_WORKSPACE_KEEP=30d
```

The variable accepts days or hours, so `12h` is also valid. The other idle variable, `CMA_SANDBOX_MAX_IDLE`, governs something else: how long a sandbox keeps running after a turn, 1 minute by default.